**Time estimates from Claude Sonnet 5.6**

The time estimates that Claude Sonnet 5.6 gives for a task usually assume that the model does the work itself. A prompt that needs a timeline should do two things: ask for the timeline, and say who will do the work. For example:

```text
Plan this refactor and include a timeline. Two engineers on our team will do the work.
```

This is one of the points to check when reviewing prompts during a migration to Claude Sonnet 5.6.